**Region location in Claude: uses and cautions**

Region location is Claude's ability to find and label parts of an image, returning bounding boxes for tables, form fields, chart elements or UI components. It serves OCR pipelines, form extraction, chart parsing, UI element location and other tasks that act on a specific area of an image. Claude's spatial reasoning has limits, so two precautions apply. The prompt should state the coordinate format expected, and a sample of results should be checked by eye before processing at scale.